A change in the retention state of content gets logged regardless of who or what changed it. Preservation past the standard retention window is rare and ordinarily follows human review at Anthropic, yet an automated safety pipeline can also initiate it, and the customer receives a record in both cases. Automated processing can trigger exactly one kind of Access Transparency event, and this is it: the preservation record, delivered on the Compliance API Activity Feed with the type `cmek_preserve`.